An IT operations lead at a logistics company handles the same request every week: a team wants Claude in its Slack channel to reach a few internal services. Once the request is approved in the company's ticketing system, she sets everything up by hand, and she would like the approval itself to trigger the setup.

The Claude Tag API is built for this. It lets an organization's own systems create a Claude Tag bundle, add what Claude needs to it, such as credentials and allowed or blocked domains, and attach the bundle to a Slack channel. Her approval workflow can therefore give a team's channel its tools. The same API lets a secrets manager rotate a credential held in a bundle. The API is in beta and available to organizations on a Claude Enterprise plan.